The Hanover Park plugin, offered in the Claude marketplace, gives users a way to view and work with their investment data from inside Claude. That data spans three areas: funds, specific companies, and LPs, meaning limited partners who invest in a fund. The plugin does this by connecting Claude with the user's data held in Hanover Park.